**Q: A teammate edited a vault credential on the Claude API platform last week. I assumed the compliance activity feed would give me a before-and-after diff. Where do I find the old values?**

You won't find them there. In the Compliance API feed (`GET /v1/compliance/activities`), an update to a vault credential's settings appears as `platform_vault_credential_updated`, and setting values are not recorded. The optional `updated_fields` array holds only the names of the settings included in the update, such as "display_name", "metadata" or "auth". An abbreviated activity looks like this:

```json
{
  "type": "platform_vault_credential_updated",
  "credential_id": "vcrd_01HX...",
  "vault_id": "vlt_01HX...",
  "updated_fields": ["display_name", "auth"]
}
```

From this you learn which credential was touched (`credential_id`), which vault holds it (`vault_id`) and which settings the update covered, but neither the earlier nor the later contents.